Tool runner helpers have different names in each Anthropic SDK, though all of them define tools that the beta tool runner executes when Claude calls them:

| SDK | Helper |
|---|---|
| Python | `@beta_tool` decorator |
| Python, async client | `@beta_async_tool` decorator, with `async def` |
| TypeScript | `betaZodTool()` (Zod validation, recommended) or `betaTool()` (JSON Schema) |
| C# | `BetaRunnableTool` |

In TypeScript, `betaZodTool()` requires Zod 3.25.0 or higher, and input to a `betaTool()` tool is not validated at runtime.